**An Outlook.com or Hotmail sign-in to Claude fails**

Blocked popups can cause this, so switch browsers or turn off ad blockers and privacy extensions, and clear your cookies and cache before retrying. Never being asked for an account type can mean Microsoft 365 is connected already; disconnect, then connect again to change accounts. Check the account type as well, since the "Work or school account" route rejects personal Microsoft accounts. In Claude's Microsoft 365 connector, the right choice for them is "Personal account."